**`claude-lock.json`**

`claude-lock.json` is the file in which `ant apply` records the ID of each Managed Agents resource it manages. `ant apply`, part of Anthropic's `ant` CLI (2.18.0 or later), prints a plan, creates or updates whatever differs from the repo's files, and writes the IDs here. The first run puts the file in the directory where the command is run, so the repo root is the place to run it. The file should be committed: the next run reads it to update the same resources instead of creating duplicates.